Three effort levels remained in Claude Code after version 2.1.72: low, medium, and high. That release dropped max, adopted the new symbols ○ ◐ ●, and swapped the persistent icon for a brief notification. Typing `/effort auto` restores the default. One version later, in 2.1.73, the effort command became usable in the middle of Claude's response, as `/model` is. The command in question is `/effort`.